**Do file uploads count under the Managed Agents create limit?**

*I use the Files API and the Skills API alongside my agents, and I'm budgeting requests. I assumed they fall under the 300-per-minute cap on creates.*

They don't. Files API and Skills API endpoints use the Claude API's standard tier-based rate limits rather than the Managed Agents requests-per-minute (RPM) limits. The per-organization RPM figures for Claude Managed Agents (beta) cover specific endpoint groups: 300 for create operations and 600 for other operations on Agents, Sessions and Vaults, and 60 for all Environments operations. For Files and Skills calls, look up the standard limits for your tier at https://platform.claude.com/docs/en/api/rate-limits and plan those requests against them.